Getting an OAuth app reviewed, whether to publish it or to update a live app's name or logo, goes through Anthropic support for one group of organizations. For them, the Claude Console can send neither the app nor a change for review. This Sign in with Claude (beta) special case applies to organizations whose default workspace is in the EU.